You hold a pixel coordinate from a Claude API response and the width and height of the file you uploaded, and you want the point as fractions in [0, 1]. Those inputs are enough for the Python helper `to_relative_coordinates`. It expects the upload's dimensions and finds the processed size internally through `resized_size`, the function that reproduces Claude's resize calculation. Its 1568 defaults describe the standard resolution tier, while high-resolution-tier models call for 2576 and 4784.

```python
def to_relative_coordinates(x, y, original_width, original_height,
                            max_edge=1568, max_tokens=1568):
    resized_w, resized_h = resized_size(
        original_width, original_height, max_edge, max_tokens
    )
    return (x / resized_w, y / resized_h)
```